# Following the `messages` list through a budgeted run

A data-cleanup agent on `claude-opus-5-6` iterates through tools for a long time, and total token use on work like this can climb significantly. Its owner limits the run with threshold compaction (Claude Messages API, beta `compact-2026-01-12`): the API pauses after each summary, the Python client counts the pauses, and the count yields a usage estimate that decides when to bring the task to an orderly close.

Every request in the run uses this call, here with a 60,000-token trigger (the minimum is 50,000) and a 600,000-token budget:

```python
response = client.beta.messages.create(
    betas=["compact-2026-01-12"],
    model="claude-opus-5-6",
    max_tokens=16000,
    messages=messages,
    context_management={"edits": [{
        "type": "compact_20260112",
        "trigger": {"type": "input_tokens", "value": 60_000},
        "pause_after_compaction": True,
    }]},
)
```

**First pause.** `response.stop_reason` is `"compaction"`, so the counter moves to 1. The client appends `{"role": "assistant", "content": response.content}`. That step is required, since the API needs the `compaction` block back to continue from the shortened prompt. The next request repeats the beta and the edit.

**Pauses two to nine.** The handling is identical. The estimate rises to 540,000, still under budget.

**Tenth pause.** Ten times 60,000 meets the budget, and the list gains two entries in this order:

```python
messages.append({"role": "assistant", "content": response.content})
messages.append({
    "role": "user",
    "content": "Please wrap up your current work and summarize the final state.",
})
```

The following request carries both the summary and the instruction to finish.

Two kinds of pause need care. The API pauses even when it writes no summary, leaving the block's `content` as `None` in Python, so the original messages stay. A summary blocked by safeguards has the stop reason `refusal`, which a check for `"compaction"` alone misses.